An analyst tool answers follow-up questions about a long annual report. Its developer wants to check that the second question's request still begins like the first, so that prompt caching can reuse it. Cache diagnostics on the Claude API makes that comparison. In the Python SDK, both turns call `client.beta.messages.create` with a `diagnostics` argument:

```python
client = anthropic.Anthropic()
SYSTEM = "You analyze annual reports. <document>...</document>"

r1 = client.beta.messages.create(
    model="claude-opus-5-6",
    max_tokens=1024,
    cache_control={"type": "ephemeral"},
    system=SYSTEM,
    messages=[{"role": "user", "content": "Summarize revenue."}],
    diagnostics={"previous_message_id": None},
)

r2 = client.beta.messages.create(
    model="claude-opus-5-6",
    max_tokens=1024,
    cache_control={"type": "ephemeral"},
    system=SYSTEM,
    messages=[
        {"role": "user", "content": "Summarize revenue."},
        {"role": "assistant", "content": r1.content},
        {"role": "user", "content": "Now summarize costs."},
    ],
    diagnostics={"previous_message_id": r1.id},
)
```

The first call opts in with `None`, since no earlier response exists. The second keeps the same system prompt, extends the history with `r1.content` and the new question, and points back to `r1.id`. The comparison result is available as `r2.diagnostics`.